**Q: What is Adaptive.ai, and what was its verdict on Anthropic's web search?**

Adaptive is an AI tool for consumers to create end-to-end apps. Anthropic featured it as a customer in the May 7, 2025 announcement of web search on the Anthropic API. Co-founder Dennis Xu said: "Anthropic's web search delivers consistently thorough results that have outperformed other tools we've tested." The comparison is Adaptive's own claim about the tools it tested. Xu added: "The depth and accuracy of Claude's responses and its ability to function as a research agent will make a significant difference in how effectively we enable our customers to build web-enabled products."